**Filter comparators in the Linear GraphQL API**

Comparators wrap each field of a Linear GraphQL API filter in the shape `{ field: { op: value } }`. The linear-api skill's reference in anthropics/claude-tag-plugins groups them by field type. All types accept `eq`/`neq`, `in`/`nin` and `null`. Numbers and dates accept `lt`, `lte`, `gt` and `gte`. Strings accept `contains`/`notContains`, `containsIgnoreCase` and `startsWith`/`endsWith`. The first example below matches unassigned issues, and the second excludes completed and canceled ones.

```graphql
{ assignee: { null: true } }
{ state: { type: { nin: ["completed","canceled"] } } }
```